**Shift+enter and ctrl+enter in the agent view dispatch input**

The dispatch input in Claude Code's agent view received new key behavior in version 2.1.248, dated August 27, 2026. Pressing shift+enter inserted a newline, which matched how the prompt behaves. Pressing ctrl+enter became the shortcut that dispatched the input and attached.